"Multi-agent coordination patterns: Five approaches and when to use them" is a Claude Platform article that Anthropic published on April 10, 2026. It is written for teams that have already decided to build a multi-agent system and now need to choose the coordination pattern that fits their problem. It follows an earlier Anthropic post, which explored when multi-agent systems provide value and when a single agent is the better choice.